**`specification/archived/` in MCP extension repositories**

The `specification/archived/` directory receives the specifications of Model Context Protocol (MCP) extensions that were promoted into the core specification. The move is tied to a release: if an extension is promoted in protocol revision R, its specification goes to `specification/archived/` once R is released. The directory sits alongside the stage directories of official `ext-` repositories, which are `specification/experimental/`, `specification/beta/` and `specification/stable/`.